**Q: Where in the Console do I make the tunnel for the Docker quickstart, and what do I need to copy out of it?**

For the manual-credentials quickstart driven by the mcp-tunnels plugin's `/create-docker-mcp-tunnel` command, open the Claude Console and use the sidebar: **Manage → MCP tunnels → New tunnel**. Give the tunnel a name, and leave **Set up programmatic access** off, because this quickstart uses manual credentials.

Next, open the tunnel and find its **Connection** section, which supplies two values. The **Domain** looks like `abcd1234.tunnel.anthropic.com`. The **Token** is revealed by clicking the eye icon, after which you can copy it. The token is a secret, so it should not be pasted into the chat with Claude.